Nobody at the climbing gym remembers who wrote the newsletter drafter, but it sends Messages API requests to Claude Sonnet 3.7. A freelancer hired to move it to Claude Sonnet 5.6 (`claude-sonnet-5-6`) looks through the list of starting models and finds no entry for anything that old.

Claude Sonnet 4 is the entry to pick. Its migration steps also cover Sonnet models that came before it, Claude Sonnet 3.7 included. On Claude Sonnet 5.6, thinking is always on, and thinking budgets, sampling parameters, prefill and forced tool use return errors. The price per token is lower than on Claude Sonnet 4, but the same text produces about 30 percent more tokens.

These steps are for Messages API code. If the gym also ran something on Claude Managed Agents, that agent would follow the separate steps for moving an agent to a new model.